**The click-to-accept BAA for Claude Enterprise**

The self-serve Business Associate Agreement (BAA) lets eligible Claude Enterprise organizations enable HIPAA directly from organization settings, with no sales or legal cycle. It is built into the flow as click-to-accept, so there is no separate document to sign and return. Clicking "Accept and Enable HIPAA" constitutes acceptance. This BAA is a standard agreement and can't be modified.